**Brand Icon Versus Initial Circle: The Two Logo Tiers Compared**

S&P Global's funding-digest skill, published in the company's partner-built plugin in the anthropics/financial-services repository, makes logos for its deal summary slide in two ways. Tier 1 draws on real brand icons, and Tier 2 draws a substitute.

*Origin of the artwork.* Tier 1 relies on the `simple-icons` npm package, which the skill says holds 3,300+ brand SVGs and needs neither API keys nor network calls. Tier 2 builds its own SVG for companies that the package lacks. Both tiers use `sharp` to turn SVG into PNG, and one command installs the two packages: `npm install simple-icons sharp`.

*Reach.* The skill puts Tier 1 at roughly 43% of typical deal flow companies. It names Stripe, Anthropic, Databricks, Snowflake, Discord, Shopify, SpaceX, Mistral AI and Hugging Face as major tech brands where coverage is strong, and niche fintech, biotech or early-stage companies as weaker ground. Tier 2 is rated at 100% coverage.

*Color.* Tier 1's `simpleIconToPng` applies each brand's official color by rewriting the opening SVG tag:

```javascript
const coloredSvg = icon.svg.replace('<svg', `<svg fill="#${icon.hex}"`);
```

Tier 2's `generateInitialLogo` always uses a gray circle with bold white lettering, in keeping with the slide's monochrome palette:

```javascript
const initial = companyName.charAt(0).toUpperCase();
```

```
<circle cx="64" cy="64" r="64" fill="#BDBDBD"/>
```

*Sizing.* A brand icon is resized by `sharp` to 128×128 with `fit: 'contain'` and a background of alpha 0, so the surrounding area is transparent. The fallback SVG is declared at 128×128 from the start and is written to PNG directly.